The breakdown-diagnosis skill in Anthropic's Claude for Manufacturing plugin has Claude run its maintenance history searches as queries, in code, and keep what they return. One filter is on the failed asset's ID. The other runs across every asset of the same model, on the symptom's own words. The work orders from each query are recorded by number in the figures block, described in `../../shared/computed-figures.md`. A count is printed from the filter, and a claim of absence names the filter that came back empty, because both kinds of claim have been wrong when written from memory.